For every conference it runs, an event production company spins up a dozen Slack channels. Its developer sketches a listener that would notice each new invitation of Claude and disable it within seconds.

No listener is needed once Claude Tag is limited to approved channels. When an organization owner has turned off the **Enable Claude Tag in Slack** default, and stored `enabled: true` values have been cleared from workspaces and unapproved channels, a channel that Claude is invited to later inherits the default. Claude stays off there. The cleanup is essential, because a channel inherits from its workspace as well as from the organization's defaults. To approve a new conference channel, the developer sets it up with `enabled` set to `true` through the Claude Tag API, a beta for Claude Enterprise organizations only.